**Q: Does Anthropic's knowledge-work-plugins repository have anything that shows how participants in a Zoom video session can send each other custom messages from a browser app?**

It does. The Zoom plugin, a Claude plugin for planning, building and debugging Zoom integrations, lives under `partner-built/zoom-plugin` in the `anthropics/knowledge-work-plugins` GitHub repository. Among its Video SDK Web examples is `command-channel.md`, found at `partner-built/zoom-plugin/skills/video-sdk/web/examples/command-channel.md`.

That file gives complete working code for custom command messaging between participants in a Zoom Video SDK session on Web. It covers the command channel's limits, the required setup order, the two events to listen for, and a comparison with the Linux and Windows native SDKs.